A reach of 31,000 employees led a quote in an Anthropic customer case study to call one rollout "one of the largest enterprise deployments globally." The company behind the rollout is Mercado Libre, which has operations in 18 countries and extended Claude beyond engineering, starting with its finance team. The product deployed to those employees was Claude Cowork.